**Q: We run Entra ID with Conditional Access device policies on a mix of Windows, Mac and Linux machines. Can I switch the whole fleet's Claude Desktop sign-in to the broker?**

Not the Linux machines. In Claude Desktop on 3P (third-party inference) with Google Cloud's Agent Platform, formerly Vertex AI, setting `inferenceVertexWorkforceAuthFlow` (since version 1.25927.0) to `broker` runs Workforce Identity sign-in through the operating system's Microsoft Entra broker. It uses Web Account Manager on Windows or Company Portal on macOS, and it does not work on Linux.

On Windows and macOS, the broker can satisfy Conditional Access device and token-protection policies. It needs Microsoft Entra ID, with the `issuer` attribute in `inferenceVertexWorkforceOidc` set to `https://login.microsoftonline.com/{tenant-id}/v2.0`.